**`blocked_domains` in the `web_search` config**

`blocked_domains` is the exclusion list for web search in `anthropic_beta_bedrock_agent`, the Anthropic Terraform provider's resource for a Managed Agents agent on Amazon Bedrock. It is an optional list of strings at `tools.agent_toolset_20260401.configs.web_search`. Web search never returns a result whose host is one of the listed domains or a subdomain of one. It cannot be combined with `allowed_domains`, the list that restricts results to chosen hosts.

```terraform
web_search = {
  blocked_domains = ["ads.example.com"]
}
```